**Routine development tasks in Claude Code**

Claude Code can handle routine development tasks beyond writing code. You can ask it to:

- Set up project environments and install dependencies.
- Stage and commit changes with descriptive commit messages.
- Run test suites and interpret the results.

These abilities are part of its design as a coding partner for the whole project lifecycle, from initial setup to deployment and maintenance.